**Before replacing the model in a costly pipeline**

A team looking at high Claude API spend often proposes switching models. One measurement should come earlier: how the existing model performs on the project's eval when it is asked to think less deeply and make fewer tool calls. That measurement is an effort sweep, a run of the eval at each accepted `output_config.effort` level. The ordering applies to models that expose an effort parameter, which not all Claude models do.